An outdated pricing workflow has spread through a software company's Claude organization, and Kenji, the IT administrator, wants to know who passed it on and to whom so he can tell those people about the new prices.

Claude's audit log and Compliance API hold the answer. Skill sharing events are captured in both as `role_assignment` events. Skills are packaged workflows that Claude can use, and plugins can bundle them. From these events Kenji can see who shared a skill or plugin, with whom, and whether the share was peer-to-peer, to a group, or organization-wide. The organization-wide type applies to skills only. The record has a limit: the audit log captures only the share event itself, not the contents of the shared skill or plugin. Kenji can trace how the workflow spread, but he can't read the old prices there.